RAG (retrieval-augmented generation), tool use and long prompts can each slow down a support chatbot built on the Claude API. A developer who started on Claude Opus 5.6 and has already reduced the effort level may find that customers still wait too long for answers. At that point a model change is worth testing. For chat and short tool tasks, `low` effort is a good fit, and it is also the level that gives the fastest replies from the model to try, Claude Haiku 5.5.